An engineer at an education nonprofit is cataloging the open materials her team studies. For Claude's lesson-planning instructions, she needs to record who holds the copyright and which license applies.

Both answers are in the front matter of the SKILL.md file for `k12-lesson-plan-creation`, in the GitHub repository anthropics/k12-teacher-skills:

```yaml
license: "Copyright 2026 Anthropic, PBC · Copyright 2026 Learning Commons · SPDX-License-Identifier: Apache-2.0. Complete terms in LICENSE and NOTICE."
```

There are two copyright holders, Anthropic, PBC and Learning Commons, each with a 2026 notice, and the license is Apache-2.0. The line points to LICENSE and NOTICE for the complete terms. The repository's README adds that, where noted, its materials were co-developed by Anthropic and Learning Commons, who collaborated to help Claude create classroom materials grounded in academic standards.